Comparable company analysis is a standard valuation method and one of the common financial workflows for which Anthropic released a set of pre-built skills. In its December 19, 2025 article on skills and Model Context Protocol (MCP) servers, Anthropic says analysts doing this work spend hours pulling financial metrics from multiple sources, applying the same valuation methodology and formatting outputs to meet compliance standards. It describes the work as repetitive, error-prone and the kind of workflow that benefits from skills and MCP working together.